# Design note: firewall rules for the Claude Desktop Microsoft 365 connector

**Context.** In Claude for Government, the Microsoft 365 connector lets Claude Desktop work with an agency's Outlook mail, calendar, OneDrive and SharePoint files, and Teams chats. Its traffic starts on each member's device and goes straight to Microsoft, so the network rules belong on the egress path that member devices use.

**Core rule.** Devices need outbound HTTPS to two hosts: the Microsoft Entra host that handles sign-in and the Microsoft Graph host that serves the data. The connector's Microsoft 365 calls need no outbound access to any Anthropic host.

**Which two hosts.** The pair follows the Azure cloud that the Microsoft tenant is in.

| Azure cloud | Sign-in host | Microsoft Graph host |
| - | - | - |
| Commercial and GCC | `login.microsoftonline.com` | `graph.microsoft.com` |
| US Government GCC-High | `login.microsoftonline.us` | `graph.microsoft.us` |
| US Government DoD | `login.microsoftonline.us` | `dod-graph.microsoft.us` |

GCC-High and DoD share a sign-in host but have different Graph hosts, so a rule set copied from one to the other is wrong in its second entry.

**File downloads.** Downloading OneDrive and SharePoint files also takes access to the tenant's own SharePoint and OneDrive hosts. Office documents, such as Word and PowerPoint files, need `*.svc.ms` as well, which Microsoft lists with its SharePoint and OneDrive endpoints for each of these clouds.

**Matching setting.** The **Azure cloud** field on the **Microsoft 365** card of the Config page names the same cloud. **Commercial** is right for most tenants, and that includes Microsoft 365 GCC, the standard Government Community Cloud. **US Government GCC-High** and **US Government DoD** are only for tenants that are actually in those clouds. A GCC agency therefore selects **Commercial** and allows the two `.com` hosts in the first row.